**Handoff note for the C# and Ruby maintainers**

Hello both. You are taking over our Claude Managed Agents (beta) integration, so here is what I wish I had known about the agent definition.

There are nine fields in total: `name`, `model`, `system`, `tools`, `mcp_servers`, `skills`, `multiagent`, `description` and `metadata`. You must supply `name` and `model`. Everything else can be left out.

Those are the API names, and your SDKs differ in places. In Ruby, the system prompt field is `system_`, with a trailing underscore. In C#, fields are capitalized (`Name`, `Model`, `System`, `Tools`, `Skills`, `Multiagent`), and the MCP server list is `McpServers`. If you copy from our Go service, note that Go capitalizes in the same way but writes `MCPServers`. Java and PHP write `mcpServers`.

Do not search for top-level `speed`, `effort` or `inference_geo` among the nine fields. They belong inside `model`, which accepts either an ID string like `"claude-opus-5-6"` or an object. In JSON, the object form is:

```json
{"id": "claude-opus-5-6", "speed": "standard", "effort": "high", "inference_geo": "global"}
```

The create response supplies defaults for the `model` fields you omit, so expect it to show more than you sent.

Our backlog includes letting this agent delegate. That is the purpose of `multiagent`: it allows an agent to hand work to other agents, as subagents or in dynamic workflows, and it can optionally let the agent consult an advisor model. Be aware that the `multiagent_20261001` type has dynamic workflows switched on unless you disable them.